**What becomes unavailable under the HIPAA configuration**

Applying the HIPAA configuration to Claude Code (local mode) and Cowork (local mode) brings those local products under Anthropic's Business Associate Agreement (BAA), and it also removes some features from a Claude Enterprise organization. Two of them can be used before the configuration is applied, though without BAA coverage, and cannot be used afterward. They are Dispatch and Cowork in the cloud.